**Q: When someone picks a different model in the road trip planner, I'd guess the app has to clone the agent or publish a new version of it. Is that how it works?**

It does neither. The road trip planner quickstart creates every Claude Managed Agents session with the `agent_with_overrides` selector, which lets a session override agent settings for that session. You can read the call in `src/app/api/session/route.ts`.

When a user chooses from the model picker, the app adds a `model` override to that selector. The same stored agent then reruns on the chosen model. The result is one agent, with no per-user copies and no new versions created by switching models.